Ending retained earnings on a Balance Sheet should equal the prior period's balance plus Net Income, less Dividends, with any adjustments added or subtracted. Written out, with RE standing for retained earnings, the test is Prior RE + Net Income - Dividends +/- Adjustments = Ending RE. It is one of the per-sheet checks that the 3-statement-model skill, from Anthropic's anthropics/financial-services GitHub repository, directs Claude to perform on a populated model template.